**Marking where projections begin on a stacked area chart**

Historical and projected revenue share one continuous plot in the revenue-by-product chart of Anthropic's initiating-coverage skill (equity-research plugin, `anthropics/financial-services` repository), so the chart marks the boundary. A gray text label, "Projected →", is placed at 95 percent of the y-axis upper limit, computed as `ax.get_ylim()[1]*0.95`, and at x=2024.2 in the example. It stands immediately right of a gray dashed vertical line at the example's x=2024, which the Task 4 code draws with `ax.axvline`.

```python
ax.axvline(x=2024, color='gray', linestyle='--', linewidth=1, alpha=0.5)
```